An empty cell is no reason to drop a column from a TRES Finance bulk transaction upload CSV. Sixteen of the 17 columns must be named in the header row whether or not a given cell holds a value, and `Fiat Value` is the sole exception. The rule is set out in `tres-upload-tx-header-validation`, a skill in the TRES Finance plugin for Claude Code.